**Anatomy of a Claude Code cloud scheduled task**

A cloud scheduled task, known earlier as a routine, is a saved job that Claude Code runs in the cloud. It ties together a prompt, the repository to work on, any connectors the job needs, and a trigger that starts it. Because the infrastructure is Anthropic's, the person who creates the task describes the job once and has no script, server or workflow file to maintain, and no machine to keep on overnight. The feature is a research preview, so behavior and limits are expected to keep moving.

There are two entry points. At claude.ai/code/routines, the creator supplies a name, instructions for what Claude should do in each session, a repository and a trigger. In the Claude Code terminal, the `/schedule` command accepts a plain-language description, such as `/schedule daily dependency audit at 9am`.

Each run has a starting point and a destination in Git. Ordinarily the starting point is a fresh clone of the default branch, and the destination is a `claude/` branch, unless the prompt names another branch. One case differs: if a GitHub pull request event triggers the run, the pull request's repository starts from the head commit of that pull request, provided that it is the first repository in the scheduled task.

Control over the destination lives on GitHub. Branch protection rules or rulesets determine which branches a run can push to. GitHub applies them to the GitHub access that was connected, and this has a consequence for anyone relying on them: a rule that the connected access can bypass does not block the push.